**A customer emailed: "I think I clicked Link profile last week, but I'm not sure it went through." Where can she look?**

Have her log in to Anthropic's Verification Portal at `portal.anthropic.com` and open **Linked accounts**. An end customer who has linked a user profile, the record your platform uses to identify her traffic to Anthropic, can see it there. She's better placed to check than you are, since Anthropic doesn't tell your platform about the link and the user profile has no field that says it is linked. The portal keeps its own login session, separate from the Claude Console and claude.ai.